The `mcp.allowed_hostnames` setting takes the exact hostname of each Model Context Protocol (MCP) server that self-hosted Claude Managed Agents may connect to. It lives in the YAML settings file:

```yaml
mcp:
  allowed_hostnames:
    - mcp.example.com
```

When the file has an `mcp` section already, edit it rather than adding another. Apply the change afterward. Matching is exact, so an entry doesn't extend to subdomains of the listed name.